Close to 2000 healthcare facilities in sub-Saharan Africa share the same health data problem, and according to Anthropic's Claude Enterprise case study on the International Rescue Committee, standardizing that data was never realistic. Delay carries a cost, because seasonal health programs have intervention periods that end, so a trend may be spotted only when "it's too late to do anything about it." Both the facility figure and that remark came from Kristy Crabtree, the International Rescue Committee's global lead of technology for programs.